The interview behind `/claude-api build-eval`, a command in the `claude-api` skill, is how Claude gathers what it needs to build an eval, meaning a graded test of a Claude-powered app on example inputs. Its first question is what the user wants to measure. Any argument supplied with the command is treated as the answer to that question, and Claude confirms it instead of asking from scratch.